**Reading exercise: four strings from an MCP tunnel repository**

You inherit a repository that deploys an MCP tunnel on Claude Platform (research preview). A text search turns up these strings. Decide how many distinct components they point to.

```text
mcp-proxy
/etc/mcp-gateway/config.yaml
gateway.config.*
renew-cert
```

**`mcp-proxy`.** This names the proxy, Anthropic's routing component. The container image, the Compose service and the Helm container all carry this name. The proxy chooses an upstream MCP server (a server in your private network) from each request's hostname, and it validates that upstream IPs fall within an allowed range. Every upstream is exposed as one subdomain under your tunnel domain.

**`/etc/mcp-gateway/config.yaml`.** No separate gateway exists. This is the path of the proxy's config file inside its container.

**`gateway.config.*`.** This again belongs to the proxy, as the prefix of its Helm values.

**`renew-cert`.** This one comes from a different component that shares the image. The setup component is the `setup` binary inside `mcp-proxy`, and it runs as a pre-install hook Job in Helm or as the `setup` service profile in Compose. With programmatic access it authenticates over Workload Identity Federation, fetches the tunnel token, generates a CA and server certificate, and registers the CA with Anthropic.

**Answer: two components**, the proxy and the setup component.

One required piece did not show up in these four strings. The tunnel stack consists of two containers, the proxy and cloudflared (the outbound connector), so look for cloudflared next. The setup component runs alongside the stack and is not counted in that pair. If a README mentions "the stack" or "the tunnel deployment", it means those two containers, which together serve one tunnel.